A platform engineer supports several business units, and each reaches Claude by a different inference route. He wants everyone to sign in to Claude Desktop on 3P from the Windows or macOS account picker, and he is looking for the switch.

Claude Desktop on 3P has one key per feature for sign-in through the OS identity broker, the operating system's Microsoft Entra sign-in component. He sets the matching key to `broker`:

- Microsoft Foundry inference provider: `inferenceFoundryAuthFlow`
- LLM gateway single sign-on: `inferenceGatewayOidcAuthFlow`
- Workforce Identity sign-in for Google Cloud's Agent Platform: `inferenceVertexWorkforceAuthFlow`
- Amazon Bedrock identity provider sign-in (through a proxy): `inferenceIdpAuthFlow`

The gateway, Workforce Identity and Bedrock flows can use the broker only when the identity provider is Microsoft Entra ID. All four flows support brokered sign-in with commercial and Microsoft 365 GCC tenants only.